Listing all whiteboard projects in Zoom and fetching a single one are done with two APIs, List all projects and Get a project. In the classic OAuth scopes reference shipped with the Zoom plugin for Claude (anthropics/knowledge-work-plugins), this pair is associated with `whiteboard_project:read` when the information is a user's, and with `whiteboard_project:read:admin` when it is the account's project information.